`prior-auth-review-skill` in Anthropic's anthropics/healthcare repository displays a notification before and after each MCP connector call. This covers provider verification via the NPI MCP Connector, diagnosis code validation via the ICD-10 MCP Connector and policy search via the CMS Coverage MCP Connector. The same pattern applies to validating CPT/HCPCS procedure codes via the CMS Fee Schedule. The NPI pair reads:

```
Verifying provider credentials via NPI MCP Connector...
NPI MCP Connector completed successfully - Provider verified: Dr. [Name]
```